`prompts/DEBUGGING_GUIDE.md` is a prompt file in the GitHub repository anthropics/riv2025-long-horizon-coding-agent-demo, and its title is "Debugging Guide for Autonomous Development". The repository was built for the AWS re:Invent 2025 demo. It holds an autonomous agent system that builds full-stack applications from GitHub issues using AWS Bedrock AgentCore and the Claude Agent SDK. The repository is archived and no longer maintained: the code is provided as-is for reference, and no further updates, bug fixes or security patches will be made.